Cooks in a restaurant group's training app ask Claude about the official plating photo of each dish. The backend re-encodes that same photo for every question, and the developer has started building a home-made cache of encoded strings to save the work.

The Files API on the Claude API is the recommended route for images used repeatedly. Each plating photo is uploaded a single time with `client.files.upload` in the Python SDK, and the backend stores the returned ID next to the dish. Later messages reference it, which avoids the base64 encoding overhead and the resending of image data:

```python
{
    "type": "image",
    "source": {"type": "file", "file_id": saved_file_id},
}
```

One exception applies. If the app reaches Claude through Amazon Bedrock or Claude Models on Google Cloud (Google managed), images must still be sent as base64, the only source type on those platforms.